Sharing one state object between two Claude SDK clients can fail when their fallback lists differ in length. In the beta client-side fallback middleware, state records which model answered. Once it has been shared with a middleware that has a longer list, the SDK can report that the state's index is out of bounds. The remedy is separation: every client gets its own state rather than reusing another client's.